`Anthropic.Models.Beta.Messages` holds the beta-endpoint equivalents of the Messages types in the Anthropic C# SDK for the Claude API. Its contents include `MessageCreateParams`, `BetaMessage`, the `BetaTool*` classes, `Speed` and `BetaRequestMcpServerUrlDefinition`. The configuration types for context editing and for compaction are defined in this namespace as well.

```csharp
using Anthropic.Models.Beta.Messages; // types for the beta endpoint
```